Regression testing is the job of a QA product built on the Claude API. Its developer wants Claude to write one script that clicks through 40 checkout pages and files each bug in a tracker reached through an MCP connector.

Programmatic tool calling, in which Claude's code invokes tools inside a code execution container (tool version `code_execution_20260120` or later), cannot drive either half of that plan. The browser use toolset, `browser_toolset_20260801`, and the computer use toolset, `computer_toolset_20260801`, accept only `"direct"` in `allowed_callers`, the field that says who may call a tool. Tools supplied by an MCP connector are also barred from being called programmatically.

So the page clicks and the MCP bug filing stay out of the script. The developer reserves the code execution version in `allowed_callers` for custom tools, such as a test-history lookup.